Cleaning up old scopes on a Linked billing app (beta, Claude Platform) includes one action that can't be reversed. An admin who opens the app's **Permissions** tab in the Claude Console and takes away the deprecated billing scope has no means of restoring it later. The scope in question is `org:billing_attribution`, found on some apps created before `billing:attribution` existed. Treat its removal as permanent when deciding whether and when to do it.